The Slack Workspaces endpoints of the Claude API are beta organization endpoints for Claude Tag, grouped under the path `/v1/organizations/claude_tag/slack_workspaces`. The group has three operations. List Slack Workspaces is a GET on the collection, Get Slack Workspace is a GET on a single workspace's `{id}`, and Update Slack Workspace is a POST to that same `{id}` path.

```
GET  /v1/organizations/claude_tag/slack_workspaces
GET  /v1/organizations/claude_tag/slack_workspaces/{id}
POST /v1/organizations/claude_tag/slack_workspaces/{id}
```